**Q:** What's the exact `multiagent` value for turning off the advisor? Claude Managed Agents, agent already on type `multiagent_20261001`.

**A:** Update the agent with the advisor explicitly disabled:

```json
{"type": "multiagent_20261001", "advisor": {"type": "disabled"}}
```

In Managed Agents (beta), omission is not removal. An update that leaves `advisor` out keeps the existing advisor, so the primary thread can still consult that model mid-turn.

This value is meant only for agents that already have the `multiagent_20261001` type. Sending it to an agent on the older `coordinator` type changes the type, which replaces the whole block: its `agents` list is dropped, and `subagents` and `workflows` take their defaults, which are on.